Claude.ai and Claude Code suit different stages of API integration, according to Anthropic's article "How to integrate APIs seamlessly" (October 27, 2025). It recommends Claude.ai, the browser interface, for evaluating new APIs, understanding authentication requirements, planning error handling before implementation, and researching vendor-specific behavior through web search. It recommends Claude Code, the agentic terminal tool, for boilerplate client code, complex authentication flows across multiple files, comprehensive test suites, and implementations that touch configuration files, environment variables and CI/CD pipelines.